**Q: Now that MCP tools can return basically any JSON, I figure schema validation is optional. Can I drop it?**

No, it is still mandatory. SEP-2106, the Model Context Protocol (MCP) proposal created on 2026-01-06, states that implementations MUST continue to validate all inputs and outputs against their declared schemas. The proposal widens what a schema may express by allowing the full JSON Schema 2020-12 vocabulary, but the values still have to conform: arguments to the tool's `inputSchema`, and `structuredContent` to its `outputSchema`.

JSON Schema validation is what handles type checking, value constraints and required fields. A tool declaring `"limit": { "type": "integer", "minimum": 1, "maximum": 100 }` still relies on it to catch a bad `limit`. The wider vocabulary adds two areas to guard: `$ref` values that point to network URIs, and composition keywords that are expensive to validate.